`X-RateLimit-Reset` and `Retry-After` are the two Zoom API response headers that say when a rate limit resets, according to the rate limiting guide in the Zoom plugin for Claude. `X-RateLimit-Reset` is a Unix timestamp for the per-second limit, and `Retry-After` is an ISO 8601 datetime for the daily limit. The guide's per-second HTTP 429 example has type `QPS` with `X-RateLimit-Reset`, whereas its daily example has type `Daily-limit` with `Retry-After`. The per-second example reads:

```
HTTP/1.1 429 Too Many Requests
X-RateLimit-Category: Light
X-RateLimit-Type: QPS
X-RateLimit-Limit: 80
X-RateLimit-Remaining: 0
X-RateLimit-Reset: 1705312800
```